**Briefing: the Board Game Design plugin**

Board Game Design is a plugin in the Claude marketplace, listed at claude.com/marketplace/plugins/board-game-design. Its purpose is to make a board game or a card game on a personal subject: the user's family, the user's friends, or an idea that the user has.

The listing sums up the plugin in one sentence: "Make a board or card game about your family, friends or idea: rules, board and cards, tested in 2,000 simulated games, ready to print." That sentence names three parts of the finished game, which are the rules, the board and the cards. It also makes two claims about the result. The first concerns testing, which the listing puts at 2,000 simulated games. The second concerns the state of the output, which the listing calls ready to print.

Under the heading "What's included", the listing shows one component, a skill named board-game-design. The skill comes with a description that states when to use it. The main case is a person who wants to make, create or design a game to play together. The description names three kinds of game (board game, card game and party game) and says that the game may be for family, friends, a couple, a club or a present. It adds a second case, in which someone asks for a game idea.

The listing page carries an "Add to Claude" link.